**The Setup hook event in Claude Code**

Hooks in Claude Code are user-defined handlers, such as shell commands, that execute automatically at specific points in Claude Code's lifecycle. The `Setup` event is tied to launch flags and doesn't fire on every launch. It fires when you start Claude Code with `--init-only`, or when you pass `--init` or `--maintenance` in non-interactive mode, meaning together with the `-p` flag.

The event suits work that you trigger explicitly from CI or a script: installing dependencies once, or running a scheduled cleanup. Initialization that each session needs belongs in the `SessionStart` hook instead.

A hook's matcher is the value that decides which occurrences of an event run the handler. For `Setup`, the matcher corresponds to the CLI flag that triggered the hook:

| Matcher | Launch command |
| :- | :- |
| `init` | `claude --init-only` or `claude -p --init` |
| `maintenance` | `claude -p --maintenance` |

The handler can also see the trigger in its JSON input. Alongside the common input fields, a `Setup` hook receives `trigger`, whose value is `"init"` or `"maintenance"`:

```json
{
  "session_id": "abc123",
  "transcript_path": "/Users/.../.claude/projects/.../00893aaf-19fa-41d2-8238-13269b9b3ca0.jsonl",
  "cwd": "/Users/...",
  "hook_event_name": "Setup",
  "trigger": "init"
}
```

Of the three launch forms, `claude --init-only` is the one that never opens a conversation. Claude Code runs the `Setup` hooks and the `SessionStart` hooks that have the `startup` matcher, and then it exits.